**`inference_data_privacy` is missing from my Create Workspace response. Why?**

Check your headers first. The Claude API includes `inference_data_privacy` in a `BetaWorkspace` response only when the request sends the beta value `efs-2026-10-01`:

```
anthropic-beta: efs-2026-10-01
```

The object describes where the Workspace's retained inference data and transcript copies go, and whether Anthropic's human review applies. With the header in place, you may still see only part of it. `safeguards_storage` is included even if your organization doesn't have External Storage enabled. The other two fields, `human_review` and `transcripts_storage`, each show up only if the corresponding feature is enabled, so treat them as optional when you parse the response.